**Five mistaken beliefs about automating with the `ant` CLI**

The `ant` CLI operates on Claude API resources from a terminal, including Claude Managed Agents sessions through commands prefixed with `beta:`. Each belief below is wrong.

*"Someone has to type every command."* Claude Code can run `ant` for you, acting on your API resources from a request in ordinary language. It needs the CLI to be installed and authenticated beforehand.

*"Error responses cannot be reshaped."* They have their own pair of flags. `--transform-error` does for an error response what `--transform` does for normal output, and `--format-error` stands in the same relation to `--format`.

*"Trimming an error leaves only the message."* The line describing the request stays. Running `ant beta:agents retrieve --agent-id agent_011CZZVDfwpymJkThABEftc3 --transform-error error.message --raw-output`, where no agent has that ID, prints:

```text
GET "https://api.anthropic.com/v1/agents/agent_011CZZVDfwpymJkThABEftc3": 404 Not Found
Agent not found.
```

*"`--transform 'content.0.text'` shows a message in full."* A message's content is a list of blocks, and this expression selects the text of the first block alone. On `ant beta:sessions:events list` it is combined with `--raw-output`, which removes the quotes, and `--format auto`, which overrides the interactive explorer that list commands open by default in a terminal.

*"Listing events is how you watch an agent work."* `ant beta:sessions:events list` is for reading messages after the agent has replied. Live viewing has a separate command, which writes each event to stdout the moment it arrives:

```bash
ant beta:sessions:events stream \
  --session-id session_01JZCh78XvmxJjiXVy3oSi7K --format jsonl
```